# The 49 steps of the Canopy build, phase by phase

The Canopy build plan (prompts/canopy/BUILD_PLAN.md in Anthropic's archived repository anthropics/riv2025-long-horizon-coding-agent-demo) gives a coding agent 49 steps for building a JIRA-like project management app. The agent is told to follow the phases in order and not to skip to frontend UI before Phases 1 and 2 are done.

**Steps 1–11, Phases 0 and 1.** Monorepo Setup comes first, followed by the Shared Contract, the `@canopy/shared` package of API schemas.

**Steps 12–15, Phase 2a (Infrastructure).** An AWS CDK stack defines a single-table DynamoDB table with global secondary indexes, Lambda, an API Gateway HTTP API, an S3 bucket and CloudFront. Snapshot and fine-grained assertion tests cover it. This phase can overlap with 2b, and it is verified with:

```bash
cd infrastructure && npm test && npx cdk synth
```

**Steps 16–23, Phase 2b (Backend).** A Lambda router in index.ts dispatches to handler modules, and db.ts holds the DynamoDB client helpers. Handlers follow for projects, issues (CRUD plus bulk update), sprints (create, start and complete through a state machine), boards, comments and search.

**Steps 24–41, Phase 3 (Frontend).** A typed fetch wrapper and React Query hooks such as `useProjects`, `useIssues` and `useSprints` come first. Routing, layout, project and issue CRUD, board and backlog drag-and-drop, sprint planning, epics, MiniSearch search, a JQL-like filter parser, burndown and velocity charts and a dashboard follow. The agent commits after each major feature group.

**Steps 42–49, Phase 4 (Integration + Polish).** The last phase adds user preferences and theme switching, export/import, keyboard shortcuts, animations, dark theme completion and performance optimization. It ends with E2E tests against the running frontend and API, then final testing and bug fixes.